A two-person team building a ski-rental booking agent has no company login system yet, and they would still like to see the browser console of their self-hosted Claude Managed Agents server. The console requires single sign-on (SSO). For trying it on the Docker Compose development stack, the release includes a mock sign-in provider, so they can look around without setting up a real one.

The convenience has a cost. Anyone who reaches the mock provider receives an administrator's token. On Docker Desktop, the sandbox containers that run the agent's tools are among the things that can reach it. Under some Docker Engine releases before 28.3.3, so are other machines on the network.

For that reason, the mock provider is for throwaway data only. The team fills their test sessions with invented bookings before turning it on.